**Reference card: model names in Claude for Foundation Models**

Claude for Foundation Models is the Swift package, in beta on the Claude API, that connects Claude to Apple's Foundation Models framework. This card covers which models it supports and how Swift code names them.

*Supported model IDs, by family*

- Fable: `claude-fable-5-2`, `claude-fable-5-1`, `claude-fable-5`
- Mythos: `claude-mythos-5-2`, `claude-mythos-5-1`, `claude-mythos-5`, `claude-mythos-preview`
- Opus: `claude-opus-5-6`, `claude-opus-5-5`, `claude-opus-5`, `claude-opus-4-8`, `claude-opus-4-7`, `claude-opus-4-6`, `claude-opus-4-5-20251101`
- Sonnet: `claude-sonnet-5-6`, `claude-sonnet-5-5`, `claude-sonnet-5`, `claude-sonnet-4-6`
- Haiku: `claude-haiku-5-5`, `claude-haiku-4-5-20251001`

*Naming a model with a constant.* A model identifier is a value of the type `ClaudeModel`. The compiled-in constants follow the API's model IDs, so writing `.opus5` selects `claude-opus-5`, and every constant brings along the capabilities of its model. In the line below, `auth` is a credential value built elsewhere:

```swift
ClaudeLanguageModel(name: .opus5, auth: auth)
```

*Finding the available constants.* Inspect `ClaudeModel` in Xcode for the current list. Constants for new models arrive through package releases.

*Naming a model that has no constant.* Construct the `ClaudeModel` directly and state what the model accepts:

```swift
let model = ClaudeModel(
  id: "claude-experimental-x",
  capabilities: .init(samplingParams: false, effortLevels: [.low, .high])
)
ClaudeLanguageModel(name: model, auth: auth)
```

*Check before committing to a model.* A released app authenticates in one of two ways: with App Attest, or through a proxy on the developer's own back end. When App Attest is the plan, review models and data retention first and settle on a model afterward.